**I allowed the host on my credential, so why does the request fail?**

*I put `api.notion.com` in my vault credential's `allowed_hosts`, which I thought opened network access for my Claude Managed Agents sandbox. The call still fails.*

The credential's list does not grant network access. On an `environment_variable` credential, `networking.allowed_hosts` controls which requests use the secret, not which requests are allowed. Reachability is set separately on the environment that the session runs in.

Both layers are required. At the credential level, the host must be eligible for secret substitution. At the environment level, networking must be `unrestricted`, or the host must appear in the environment's own `allowed_hosts`. A domain missing from either layer makes the secret-substituted request fail, so check that your environment also lets the agent reach `api.notion.com`.